A voice-controlled smart-home hub uses a streaming client and a storage layer that its team wrote by hand. With Claude Opus 5.5, thinking blocks go missing from the replayed history although no feature was built to remove them.

Preserved thinking on the Claude API links each `thinking` block to the one before it, and a gap or re-ordering reports `predecessor_missing` or `predecessor_reordered`. The common causes make a short audit list:

- a filter on `type == "thinking"`;
- a serializer that drops unknown block types or skips empty `thinking` blocks;
- a hand-rolled stream parser that loses the `signature_delta`;
- strip-and-retry logic that keeps no record of what it stripped.

A related bug looks different: a serializer that keeps the block but drops its empty `thinking` field gets a 400 instead. The replayed blocks should stay a contiguous window of the original, with any forced strip deterministic and recorded.